**`/v1/user_profiles` needs no workspace ID on Anthropic-managed Google Cloud**

`/v1/user_profiles` is the path of the user profile routes on Claude Models on Google Cloud (Anthropic managed), the Anthropic-operated Claude API reached through a Google Cloud project. These routes don't need the workspace ID, the `wrkspc_` value that `ANTHROPIC_GOOGLE_CLOUD_WORKSPACE_ID` normally holds. One other group shares the exemption: organization-level routes, identified by paths that start with `/v1/organizations/`.